`resources.memory_store.memory_store_id` identifies the memory store attached to sessions created from a deployment. The attribute is a read-only string in the `anthropic_beta_deployment` data source of the Anthropic Terraform provider, and its value has the form `memstore_...`. One condition applies to it: the store must belong to the caller's organization and workspace. It sits alongside `access` and `instructions` in the same `memory_store` entry.